An online ticket marketplace uses Claude to write event descriptions, and during big on-sale days its Java service receives 429 Too Many Requests responses. A developer added `Thread.sleep` with a fixed pause before trying again, and now wonders how long that pause ought to be.

The Anthropic Java SDK already chooses the wait for its own automatic retries. Between attempts it waits as long as the response's `retry-after` header says. Otherwise it uses a short exponential backoff, meaning a brief delay that grows from one attempt to the next. Since 429 is among the errors the SDK retries, up to two times by default, the hand-picked sleep duplicates built-in behavior while ignoring the timing that the server sent. The developer can remove it and, if more attempts are wanted, raise `maxRetries` on the client builder.